**Q: Same prompt, newer Claude model, and I'm not getting what I pictured. My prompt just says "write a product summary." Where do I start?**

Start by spelling out what you pictured. When you carry a prompt from an earlier Claude generation over to a current Claude model, be specific about the behavior you want and describe exactly what should appear in the output. "Write a product summary" leaves the length, audience and structure unstated. A more precise version could read:

```text
Write a product summary of three short paragraphs for first-time buyers. Cover what the product does, who it suits, and how it is set up.
```

Go through each migrated prompt and look for expectations that exist only in your head, then put them into words.